Four kinds of claim are named to explain why a non-lawyer should not get a go-ahead on a firing without attorney review: wrongful termination, discrimination, retaliation and wage-law claims. The reasoning is that each one traces back to how the termination decision is structured, so ending someone's employment carries legal consequences. Anthropic's employment-legal plugin makes this argument in its `termination-review` skill, in the claude-for-legal repository, as the basis for the gate it applies when the user's Role is Non-lawyer.